**Subtracting the timestamps in a sample Managed Agents grant**

Take 1796745645 and subtract 1796745600: the result is 45. Those two numbers are the expiry and issue times in the documented example of a workload authorization grant, a beta feature of Claude Managed Agents in which a JWT identifies an agent to your authorization server. No grant lasts longer than 45 seconds from issue. The example's third timestamp, 1796745585, precedes the issue time by 15 seconds and marks the not-before time. In the claims, issue, not-before and expiry are named `iat`, `nbf` and `exp`.